A moving company's operations director distrusts the lone dollar figure she was handed for testing a Claude-powered quote drafter. She can't see which assumptions produced it.

The remedy for any eval of a Claude API app is to write out the arithmetic, using numbers from the pilot, the small trial run made first. The estimate states the pilot's case count M, the median input and output tokens with their range, the model's prices in $/MTok, and the cost per case C with a low-high range:

```
Pilot: M cases, median ~Xin / ~Xout tokens (range Xlo-Xhi).
At <model> prices ($A/MTok in, $B/MTok out): ~ $C/case (range $Clo-$Chi).
Full run = N cases × R reps × $C ~ $Y (range $Ylo-$Yhi), ~Z minutes.
```

N is the full case count and R the repetitions per case. With every term visible, the director can question a specific token count or price before accepting the total.